**How Abstractor Feedback Reaches Claude in Carta Healthcare's Lighthouse**

Clinical data abstraction is the work of turning patient records into standardized data for clinical registries, which hospitals use to benchmark outcomes and find gaps in care. Carta Healthcare's platform for this work, Lighthouse, runs on Claude in Amazon Bedrock. The trained abstractors who review its output also influence how it operates, and they do so through prompting.

In Lighthouse, the prompt is the mechanism by which clinical expertise directly shapes Claude's reasoning. An abstractor who notices that a particular registry data point is not being extracted correctly explains why. That explanation covers the edge cases, the documentation patterns, and whatever the current prompt is missing, and it becomes a direct input to how Claude handles that field.

Hannah Glaser, Applied AI Applications Manager at Carta Healthcare, said this kind of input arrives routinely: "Our clinical abstractors regularly hand us long explanations of how a specific data point works in practice." According to Glaser, the company uses that feedback directly in its prompts, where the alternative would be weeks spent translating it into data science models and custom code.

Turnaround on an individual correction is short. Anthropic's April 8, 2026 article in the series "How startups build with Claude" reports that Carta Healthcare converts an abstractor's explanation into a revised prompt and ships it the same day. The article credits this to the company's early priority on context engineering, the work of deciding what information a model receives, what is excluded, and in what sequence. At Carta Healthcare that meant a pipeline that assembles the right documentation, timeframe, and priority order at runtime.